**`"summarized"` vs `"omitted"` for Claude's thinking display: what's the practical difference?**

These two `thinking.display` values in the Claude Messages API work without any beta header, and they treat both kinds of thinking block, reasoning blocks and progress update blocks, in opposite ways.

`"summarized"` fills both kinds with summary text. Nothing in the output marks which summaries are progress updates and which are reasoning, so you can't sort them apart. `"omitted"` leaves both kinds empty, and on a streamed response no thinking text gets sent, which means the answer begins sooner.

```json
{"thinking": {"type": "adaptive", "display": "omitted"}}
```

Billing is identical either way. Use `display` only with type `"adaptive"` or `"enabled"`, since it returns a 400 error with `"disabled"` or `"between_tools"`.